The organization's total is the first number to compare when a past month's rows change in a project report from the Usage and Cost Analytics API on Claude Platform (beta, header `analytics-usage-cost-2026-08-24`). A total that changed along with the rows means that usage and cost were updated later, as the API's data freshness rules allow. The other cause is movement between projects, which can affect some usage from before December 15, 2026 (UTC). A move of that kind does not alter the total.